**Newer Python installed, warning still showing**

A data engineer, Lena, has two Python installations on her workstation, an old one and a recent one. When she opens the `/claude-security` menu of the Claude Security plugin in Claude Code, a warning names the old version.

The plugin looks at the first `python3` on `PATH`, the list of folders the shell searches for commands, and it needs version 3.9 or later. The fix depends on the machine. Where no `python3` exists, install Python 3. In Lena's case, she puts the newer `python3` first on her `PATH`. She can confirm which one now comes first:

```
python3 --version
```

After either fix, the last step is to start a new Claude Code session. The plugin's tooling uses only the Python standard library.